Connecting Claude to any MCP server and database through a single governed path is the job that Palo Alto Networks claims for one of the plugins in the Claude marketplace. That path is the Idira Identity Broker, and the stated aim is to secure AI agent access with identity-first controls. The plugin is Idira Secure AI Agents, listed in the marketplace as "Secure AI Agents".